Field inspectors at an agriculture agency take their laptops to farms and connect through phone hotspots. Their device manager, Owen, learns that an inspector used another agency's Claude for Government account on the road, although the same account is refused at headquarters.

Tenant restrictions in Claude for Government rely on the agency's network appliance injecting the `Anthropic-Allowed-Tenant-Ids` header, which lists the permitted tenants. Requests that do not pass through the appliance, such as those from a device that is off the network, do not carry the header and are not restricted. The hotspot traffic never touched the appliance, so Claude for Government had no list to check.

Editing the allowlist will not close this gap. Owen needs to pair tenant restrictions with the agency's existing controls that ensure managed devices route their traffic through the appliance.